To influence when an agent in Claude Managed Agents starts a workflow run, which is the background execution of a program that runs many agents, write the guidance into the agent's system prompt. That instruction matters because the agent chooses the moment to use a workflow, delegate to a subagent, or consult an advisor model. Your part is to choose which of those three it may use and, optionally, to restrict it to agents you list. This division of roles is how the multiagent orchestration beta works.